To hear about the first failed refresh of an `mcp_oauth` credential in Claude Managed Agents (beta), a webhook endpoint has to be subscribed to `vault_credential.refresh_failed` before the failure happens. A subscription added an hour later receives nothing about that earlier failure. The same gap opens while an endpoint is disabled, since events from that period aren't replayed once it is enabled again. The rule behind both cases is subscription scope: an event goes only to endpoints subscribed to its type at the moment of emission.